`size_bytes` is a numeric field of `ArtifactRetrieveResponse`, the object that the Claude Compliance API returns as artifact version metadata. It states how large the artifact content is, measured in bytes, with the content taken in its UTF-8 encoded form. Its type is `number`.

```
size_bytes: number
```